Letting a person approve each shell command before it runs is handled in one Claude Managed Agents sample by configuring bash as `always_ask`. Each command then parks the session, and an inline Allow/Deny gate shows up in the chat and is still there after a reload. The same app draws tool activity as dedicated cards: a terminal for `bash`, a diff for `edit`, source cards for `web_search`, and a chart for `show_chart`, which runs on the client. The sample is the `assistant-ui/` quickstart in Anthropic's claude-quickstarts repository.